**Which fields of an in-use external key can still be edited?**

*Our external key config is already attached to a workspace. What can I still change through the Claude API?*

You can still change `display_name`, the human-friendly label. The Claude API's Update External Key endpoint (`POST /v1/organizations/external_keys/{external_key_id}`) treats it as editable at all times, so this body is fine on a config that is in use:

```json
{"display_name": "prod-us-key"}
```

The other two body parameters are locked in your case. `geo` (the data residency geo) and `provider_config` (the KMS provider identity and auth coordinates) cannot be changed once any workspace references the external key config. A single referencing workspace is enough to lock them. Google Cloud keys have a further limit: their provider and `key_name` cannot be changed at all.